**Getting segment 1's voice into an mp3**

To reuse the voice from the first segment of a Seedance 2.0 R2V video, its audio has to be saved as a separate file. With ffmpeg alone, the QuickDesign skill's fallback command is:

```bash
ffmpeg -y -i seg1.mp4 -vn -acodec libmp3lame -q:a 2 seg1-audio.mp3
```

No manual upload follows, because the QuickDesign CLI auto-uploads a local path given to `--reference-audio`. The primary route in the skill's voice-continuity workflow is the CLI's own extraction command:

```bash
quickdesign video extract-audio seg1.mp4 -o seg1-audio.mp3
```